**`BedrockBackend.fromEnv()` in the Java SDK**

`BedrockBackend.fromEnv()`, from `com.anthropic.bedrock.backends.BedrockBackend`, gives `AnthropicOkHttpClient.builder()` a backend for Claude on Amazon Bedrock (`bedrock-runtime`). It uses the default AWS credential provider chain. Setting a `us.` model ID on `MessageCreateParams.builder()` selects the US regional endpoint (CRIS). Claude Opus 4.6 doesn't support API version `2026-10-21` on Bedrock, so keep an earlier Java SDK version pinned.

```java
import com.anthropic.bedrock.backends.BedrockBackend;
import com.anthropic.client.AnthropicClient;
import com.anthropic.client.okhttp.AnthropicOkHttpClient;
import com.anthropic.models.messages.MessageCreateParams;

void main() {
    AnthropicClient client = AnthropicOkHttpClient.builder()
        .backend(BedrockBackend.fromEnv())
        .build();

    var message = client
        .messages()
        .create(
            MessageCreateParams.builder()
                .model("us.anthropic.claude-opus-4-6-v1")
                .maxTokens(256)
                .addUserMessage("Hello, world")
                .build()
        );
}
```